A camping-gear rental company has set file cleanup for idle sessions to `0` after a database restore. Its engineer reaches for the quickest restart: `docker compose start` on one stack, scaling the dispatcher up on the cluster.

Neither suits self-hosted Claude Managed Agents, where sandboxes have to start in a way that applies the new workspace retention value. `docker compose start` keeps the old one. On Docker Compose, from the terminal that started the servers, the command is:

```
docker compose up --build -d
```

On Kubernetes, the engineer runs `helm upgrade` on each release of the sandbox chart, and that starts the release's dispatcher. Scaling the dispatcher up first is out, and so is `helm rollback`, which can raise the value again. When the upgrade stops on a conflict over `.spec.replicas` and nothing else, the engineer reruns it with `--force-conflicts`.